Multi-turn vision on the Claude API accepts additional pictures as a conversation continues. A new `user` turn carries them in the form used for the opening turn: a text label, then an `image` block. A model such as Claude Opus 5.6 has access to every image from earlier turns, which travel in the conversation history that each request resends. The new turn's `content` therefore holds only what is new. This Python dictionary is a follow-up turn, with `image3_data` holding a base64 PNG:

```python
new_turn = {
    "role": "user",
    "content": [
        {"type": "text", "text": "Image 3:"},
        {"type": "image", "source": {"type": "base64", "media_type": "image/png", "data": image3_data}},
        {"type": "text", "text": "How does Image 3 differ from Image 1?"},
    ],
}
```